**Reading a Java client for Amazon Bedrock from the imports down**

Claude on Amazon Bedrock can be reached with one of Anthropic's client SDKs, which support Bedrock, or straight through an AWS SDK such as Boto3. A Bedrock call differs slightly from a direct Claude API call. This Java program takes the Anthropic SDK route:

```java
import com.anthropic.client.AnthropicClient;
import com.anthropic.client.okhttp.AnthropicOkHttpClient;
import com.anthropic.bedrock.backends.BedrockBackend;
import com.anthropic.models.messages.MessageCreateParams;
import com.anthropic.models.messages.Message;

void main() {
    AnthropicClient client = AnthropicOkHttpClient.builder()
        .backend(BedrockBackend.fromEnv())
        .build();

    MessageCreateParams params = MessageCreateParams.builder()
        .model("global.anthropic.claude-opus-4-6-v1")
        .maxTokens(1024L)
        .addUserMessage("Name three uses for a hash map.")
        .build();

    Message response = client.messages().create(params);
    response.content().stream()
        .flatMap(block -> block.text().stream())
        .forEach(textBlock -> IO.println(textBlock.text()));
}
```

**Imports.** Of the five, only `BedrockBackend` sits in a Bedrock package, `com.anthropic.bedrock.backends`.

**Client.** Handing `BedrockBackend.fromEnv()` to `.backend(...)` is what aims the client at Bedrock.

**Request.** The model ID selects Claude Opus 4.6, and `client.messages().create(params)` sends the message.

**Reply.** The final statement walks the content blocks, keeps the text blocks and prints each one.

The build needs two artifacts, both restricted to major version 2:

```groovy
implementation("com.anthropic:anthropic-java:2.+")
implementation("com.anthropic:anthropic-java-bedrock:2.+")
```

Maven expresses the same limit as the range `[2.0.0,3.0.0)`. Version 2 is the last major version before API version `2026-10-21`, which models numbered 4.6 or lower, including this one, don't support on Bedrock; sending it can produce a 400 error.

This setup applies to `bedrock-runtime`, the endpoint for the `InvokeModel` and `Converse` APIs, where streaming uses AWS event-stream encoding. Bedrock's other Claude endpoint, `bedrock-mantle` (Claude in Amazon Bedrock), speaks the Messages API at `/anthropic/v1/messages` and uses SSE for streaming.